**What happens to paths and query strings in an MCP tunnel**

An upstream MCP server behind a Claude Platform MCP tunnel (research preview) receives the same path and query string that arrived at the proxy, with no rewriting. Two requests for one hostname with different paths go to the same upstream, so a path cannot be used to choose between servers. This follows from the proxy's route matching, which selects a `routes` entry purely by hostname.